# Worked Example: A Paused RFQ in Claude for Manufacturing

Suppose an estimator using the Claude for Manufacturing plugin pauses an RFQ partway through intake. The plugin's `shared/replies.md` describes how the skill keeps that work on the private artifact page `Open work: <company>`.

**Recording the pause.** The RFQ gets one line in the `## Open inquiries` block, and its intake form is written to `inquiries/<customer-slug>-<rfq_reference>.intake.txt`. No approval gate applies to this write, because the page is the person's working record and not plant configuration; the gates inside the workflow itself still apply. The skill changes a single entry:

```
python3 -I <this skill's folder>/../../shared/scripts/plant_setup.py put --block "<block>" --entry <reference or event id> --text-file <file holding the new text> [--company "<company>"] --by <skill>
```

The `## Dashboards` and `## Sourcing events` blocks, and every other file, are left byte for byte. The page is saved in the same turn.

**Meeting a newer version.** If the publish is refused because a newer version exists, the skill re-reads the page, runs `install` on it, repeats only this run's `put` and publishes again. It never forces the publish. After two refusals it stops and prints the block, marked not saved. The phrase "saved to your Open work page" is used only after `saved` returned `ok: true` in that run.

**Resuming.** In a new chat with no project and nothing attached, in Claude Code or Cowork, the RFQ is available again as long as the artifact tools exist. The page's readable view shows references and states and never a price.

**Closing.** Once the RFQ is quoted, declined or withdrawn, its line moves to `## Closed`:

```
- <reference> | <state> <close date>
```

The close date is the first date after the reference, and the RFQ's files are dropped 90 days later.